**Q: Does the procedure-coding skill's final answer include descriptions or a rationale next to each code?**

No. Step 3 of the procedure-coding skill in Anthropic's anthropics/healthcare repository, titled "Output," asks for a bare list. Once its tool calls to the code lookup connectors are finished, Claude is told to output only the codes that belong on the claim, one per line, with no other text. Each code is listed once. The list can hold CPT codes and HCPCS Level II codes (one letter plus four digits) for the encounter, but the step leaves no room for descriptors, headings or explanations beside them.